**Switching to Anthropic-served git when you can only edit environment variables**

Chen manages Claude Code self-hosted runners (public beta, Team and Enterprise plans) through a deployment template. Another team owns the start command, and he can change only the environment. He wants Anthropic to handle clones and pushes for the company's github.com repositories.

The Anthropic git proxy does this, and it has two switches. One is a flag on the runner's command, `--use-anthropic-git-proxy`. The other suits Chen, a variable in the runner's environment:

```bash
CLAUDE_RUNNER_USE_GIT_PROXY=1
```

Either way, the runner deletes and replaces the global git config of the user it runs as, so it must run as a dedicated user or in a container. Chen also confirms Claude Code v2.1.267 or later, Git 2.32 or later and `--capacity 1` before rolling out.